**Numbered menus in Claude Code's screen reader mode**

Numbered lists replace menus when the Claude Code CLI runs in screen reader mode, which requires version 2.1.181 or later. The user no longer moves a highlight with the arrow keys. Each option is heard as a numbered line, and the user types the number of the desired option and presses Enter. Yes-or-no prompts are answered by typing `y` or `n` and pressing Enter.